The Claude Fable 5.1 to Claude Fable 5.2 upgrade moved score and cost up on one benchmark and down on another. On 463 problems of Anthropic's SWE-bench Pro subset (those whose reference solutions pass with no network access), at default effort, the solve rate rose from 92.4% to 96.3% and cost per solved task rose from $1.17 USD to $1.39 USD. On the 44 DeepResearch Bench II tasks scored for every model, Fable 5.2 cost 20% to 61% less at each effort level and scored 4.7 to 7.0 points lower.